Mei has a shell script that summarizes the day's changes by running `claude -p` with nobody watching. Since she signed in to her organization from Claude Code, one of the script's tool calls gets refused. In her interactive terminal, the same call now shows a prompt that she can approve.

This is the **Built-in tool policy** on the **Capabilities** page of the Enterprise Admin Console. When an admin sets an entry to `ask`, Claude Code asks the developer before each call that matches the entry. A person at a terminal can answer. In a script that runs `claude -p`, nobody can answer, so Claude Code refuses the call.

Values saved on this page for Claude Desktop also apply in the terminal. Mei's admin should look through the `ask` entries under **Organization settings > Desktop 3P** and consider which unattended scripts make matching calls.